**Five misconceptions about sending thinking blocks back to Claude**

Thinking blocks contain the reasoning that Claude does before answering. Developers return them to the Claude API as part of the conversation history, and several wrong assumptions surround that step.

**"I have to delete old blocks myself."** No removal is needed. Which of the returned blocks stay in the context is set by the model.

**"Old reasoning in the context makes answers worse."** Keeping blocks does not hurt model performance, and it allows prompt cache hits from one part of a conversation to the next. The real trade-off is that more of the context window is used.

**"An empty block costs nothing."** A kept block is measured by the full thinking behind it, even if its `thinking` text is blank. On Claude Opus 5.5, one first request had 64 input tokens and 505 output tokens, with hidden thinking making up 163 of the output. The next request registered 583 input tokens.

**"Turning thinking off ends the thinking charges."** Blocks from earlier turns can remain in the context with thinking off, and they can be billed as input. The opposite surprise exists too: a block can be dropped after a model switch or an edit to the history, following the preserved thinking rules.

**"Cached thinking isn't counted."** Thinking blocks read from the prompt cache count as input tokens. That holds even though the developer never sees them a second time.